**Identifying a Claude service from where requests go**

When you can see the URLs that an application calls, they tell you whether Google is operating the Claude models. Check two things: whether the host is a Google Cloud Agent Platform host, and whether the path includes `.../publishers/anthropic/models/{model}`. A request with that host and path belongs to the Google managed service, whose full name is Claude Models on Google Cloud (Google managed), as opposed to the Anthropic managed service that Google Cloud also sells.